**Which identifier goes in the URL when deleting a Claude spend limit?**

*Deleting a spend limit via the Claude API. Do I pass the user's ID or the workspace ID in the path?*

Neither. The beta Delete Spend Limit endpoint identifies its target by the ID of the Spend Limit itself. Its only path parameter is `spend_limit_id`, a string, which fills the last segment of `DELETE /v1/organizations/spend_limits/{spend_limit_id}`. With the ID stored in a shell variable, the URL looks like this:

```
https://api.anthropic.com/v1/organizations/spend_limits/$SPEND_LIMIT_ID
```

So even when the limit is a per-user override in a Claude Enterprise organization, or a workspace limit in a Claude Console organization, the value you supply is that limit's own ID.